Nine of the 18 tools in one Claude marketplace connector are agent tools, which makes them the largest group on its listing:

- `nimble_agents_list`
- `nimble_agents_get`
- `nimble_agents_run`
- `nimble_agent_run_async`
- `nimble_agents_status`
- `nimble_agents_generate`
- `nimble_agents_publish`
- `nimble_agents_update_from_agent`
- `nimble_agents_update_session`

That connector is Nimble, which provides real-time web search and extraction for AI agents and can be added to Claude from claude.com.